A law school clinic needs to know whether a new matter clashes with its other clients: an opposing party it represents or once represented, a related party the student or clinic might conflict with, or a positional conflict, where the case seeks something that would hurt another clinic client. Those three questions are the minimum, on top of the conflict-check process in the clinic's CLAUDE.md configuration file. The instruction is to flag for professor review: "Don't resolve the conflict — surface it." This is Step 4 of the `/legal-clinic:client-intake` skill in Anthropic's claude-for-legal legal-clinic plugin.